A startup's only lawyer is watching the budget. The company plans a single hire in Ireland, and she wonders whether a thorough plan from Claude would let her skip paying a local firm this once.

The international-expansion skill in the employment-legal plugin of Anthropic's claude-for-legal repository rules that out. It states that it is not a substitute for engaging outside counsel: "every new country requires local counsel, no exceptions." One hire in a new country still falls under that rule.

The skill contains no country-specific employment law, because the rules change frequently and vary by role, headcount and industry. It prepares the engagement by drafting a briefing request that serves as outside counsel's agenda. It says to send that request at the start and not to ask piecemeal, and it adds the request to the project's tracker as an open item owned by Outside Counsel.